With full administrator rights, a developer at a board-game publisher tries to purge old object versions from the bucket connected to a Claude-based rules-explainer service. Deleting versions under `slab/` is refused every time.

The refusal comes from the bucket policy that the Terraform setup file installs on an Enterprise Frontier Safeguards (EFS) customer-held Amazon S3 bucket for Claude Platform:

```hcl
{
  Sid       = "NobodyHardDeletesSlabVersions"
  Effect    = "Deny"
  Principal = "*"
  Action    = "s3:DeleteObjectVersion"
  Resource  = ["${local.bucket_arn}/slab/*", "${local.bucket_arn}/safeguards-data/slab/*"]
}
```

Because the principal is `*`, no request from anyone can permanently delete a version under `slab/` or `safeguards-data/slab/` while the statement stands. Lifecycle rules still remove versions. If the aim is to empty the bucket, this statement has to be removed first; while the bucket is in use, the policy must not be edited.